A ski resort's operations tool needs to answer questions like "How long do lift lines get if we close one chair at noon?" Estimating that in prose is guesswork; the manager wants thousands of simulated arrivals and a chart of the waits.

That is the kind of job the Claude API's code execution tool is for. The tool gives Claude a sandboxed container with Bash commands, file operations and Python pre-installed. On supported models such as `claude-opus-5-6`, Claude runs code when a request benefits from computation or file handling:

- running algorithms or simulations, like this queue model
- analyzing data, parsing files or building visualizations
- non-trivial math with large numbers, many steps or precision-sensitive results

The developer adds `{"type": "code_execution_20250825", "name": "code_execution"}` to `tools` and describes the scenario. Claude then reports its findings along with any charts, calculations or analysis it produced.